Monthly billing on a Claude Team plan is based on the seat count at the start of each billing cycle. Anthropic charges for however many seats are on the plan at that moment. If members are removed in the middle of a cycle, their seats become available to assign to other team members, and no immediate credit or refund follows.